US K-12 educators who want premium Claude features without paying can get them through an Anthropic program built for their schools. The features include skills for teaching work and a link to evidence-based curricula that line up with state standards, and districts are eligible as well as individual educators. Anthropic calls this free offering Claude for Teachers.